More than 2,000 provider contracts a week are negotiated by a deal-making agent at one company that builds on Claude. The agent is part of an effort to assemble a national provider network using agents on Claude, and the company behind that network and the agent is Curative.